A quick check beforehand is better than a correction during a board meeting. For a revenue-versus-economy chart produced by Claude Cowork, that means comparing the extracted revenue numbers against the slide in one of the original decks, and making sure the economic values from FRED correspond to the quarters that were asked for, such as Q1 through Q4 2025. Both checks belong before the chart is placed in the presentation.